An admin who finds a Claude Platform workspace already limited to US inference, without anyone having configured it, may be looking at the result of an automatic migration. Organizations that previously opted out of global routing had that choice converted for them, so requests made with the workspace's API keys still run on US-based infrastructure and existing code works unchanged. The values written were `allowed_inference_geos: ["us"]`, limiting the usable geos, and `default_inference_geo: "us"`, the geo used when a request names none.